**Claude in Chrome: An Overview**

Claude in Chrome is an Anthropic product that brings Claude into the user's browser. Once there, Claude works alongside any page. Two points define the product: the place where Claude operates, which is the browser, and the breadth of what it can accompany, which is any page and not a single designated site.

The Claude Help Center maintains a collection named "Claude in Chrome" that holds five articles. Their titles mark out the areas of the product that have dedicated guidance:

1. "Get started with Claude in Chrome" is the entry point for a new user.
2. "Claude in Chrome permissions guide" is devoted to permissions.
3. "Use Claude in Chrome safely" addresses safe use.
4. "Claude in Chrome admin controls" concerns the controls for administrators.
5. "Claude in Chrome troubleshooting" deals with problems.

Permissions and safety each receive an article of their own, separate from the introductory one. A person who is learning to have Claude work beside web pages therefore has three articles to consult on beginning, permissions and safe use, while the remaining two serve administration and problem solving.